**Q: New to this plugin. I figured `/ip-legal:fto-triage` covers every kind of IP risk for a launch, brand names and trade secrets included. True?**

That's broader than its actual scope. In Anthropic's claude-for-legal ip-legal plugin, `/ip-legal:fto-triage` is a freedom-to-operate triage, a structured first look at patents that could block a product, process or feature. It lists trade-secret and trademark analysis among the things it does not handle.

For those, the skill directs you to a different one in the same plugin, used with the right mode:

```
/ip-legal:infringement-triage
```